**Q: Could someone show me the wiring for HTML previews on clarifying questions with the TypeScript Claude Agent SDK? I can't tell where the setting goes or where the markup shows up.**

The setting goes under `options.toolConfig` in your `query()` call, and the markup arrives in the `input` argument of `canUseTool`, the callback that receives Claude's `AskUserQuestion` calls:

```typescript
import { query } from "@anthropic-ai/claude-agent-sdk";

for await (const message of query({
  prompt: "Help me choose a card layout",
  options: {
    toolConfig: {
      askUserQuestion: { previewFormat: "html" }
    },
    canUseTool: async (toolName, input) => {
      // input.questions[].options[].preview is an HTML string or undefined
      return { behavior: "allow", updatedInput: input };
    }
  }
})) {
  // ...
}
```

Each `preview` is either an HTML string or `undefined`, so check it before rendering. The callback above simply allows the call. A real handler shows the questions, collects selections, and returns `questions` together with `answers`.